**`autoModeClassifierModel` after the built-in check ends**

`autoModeClassifierModel` chooses the model for Claude Code's built-in Auto mode safety check in Claude Desktop on 3P, and that check ends for all organizations. Choosing a model doesn't bring the check back once it has ended. After it ends for all organizations, the key has no effect in Claude Desktop 19.9903.1 or later, and the app asks the model provider for the review even where server-side Auto mode checks are off. Remove the key when two conditions hold: the built-in check has ended, and you have updated every device.